Least privilege is the recommended approach to sandbox networking in Claude Managed Agents (beta): open no more access than the agent needs, and review the permitted hosts on a regular basis. For an agent that calls `api.example.com`, uses MCP servers and installs packages, the cloud environment combines `limited` networking with an explicit `allowed_hosts` list. The Python `config` argument reads:

```python
config={
    "type": "cloud",
    "networking": {
        "type": "limited",
        "allowed_hosts": ["api.example.com"],
        "allow_mcp_servers": True,
        "allow_package_managers": True,
    },
},
```